**Confirming that the containerized Claude Agent SDK server is up**

Before sending prompts to the research agent hosted in Docker, you can confirm that its server answers. In the "Hosting your agent" cookbook, where a Python Claude Agent SDK agent runs under docker-compose, the sign of a running server is the body `{"status":"ok"}`. It comes from the `/health` endpoint, which the notebook calls after a three-second pause following startup:

```bash
cd hosting/docker && docker compose up --build -d
sleep 3
curl -s http://localhost:8000/health
```